Opus, Sonnet and Haiku models on Claude Platform support parallel tool use, in which Claude may call several tools within one response. These are the supported model IDs in each of the three families:

- Opus: `claude-opus-5-6`, `claude-opus-5-5`, `claude-opus-5`, `claude-opus-4-8`, `claude-opus-4-7`, `claude-opus-4-6` and `claude-opus-4-5-20251101`
- Sonnet: `claude-sonnet-5-6`, `claude-sonnet-5-5`, `claude-sonnet-5` and `claude-sonnet-4-6`
- Haiku: `claude-haiku-5-5` and `claude-haiku-4-5-20251001`